**`cmek_key_disabled` (Get Token Usage By Dimension)**

`cmek_key_disabled` is the one endpoint-specific error code of Get Token Usage By Dimension, the beta Claude API analytics endpoint at `GET /v1/organizations/analytics/usage`. It comes with HTTP status 400, and it appears in the response body as the value of `error.details.error_code`. This code is not the only possible failure: like any method of the Claude API, the endpoint can also answer with the general HTTP errors.